**If `url_sources` blocks a link, is there a special error code so I can tell it apart from a URL nobody ever mentioned?**

There isn't a separate code. The `url_sources` parameter on Claude's web fetch tool turns off or narrows the places a fetchable URL may come from. When a URL appeared only in places that it excludes, the fetch returns the same error as for an address that never appeared in the conversation:

```json
{
  "type": "web_fetch_tool_result_error",
  "error_code": "url_not_in_prior_context"
}
```

For example, with `"user_input": {"type": "none"}`, a link that exists only in a user message produces this code. When you debug it, look for the URL in the conversation first, then compare where it appeared against your `url_sources` settings.